A jewelry maker runs short video ads and wants to see which individual ad earns its cost, not just how the whole campaign did. She also needs fresh images for next month and has only a written description of what she wants.

In the ad-manager skill of Anthropic's Small Business plugin, TikTok Ads is the native connected path, reached through the TikTok MCP. It supplies spend, impressions, clicks, results and cost per result, and it does so at three levels: campaign, ad group and ad. The ad-level figures are the ones that let her compare one video with another.

For the new images, the skill lists Canva as available. Its role is generating creative assets from a written brief, so her description serves as the starting point.